# How to have a first conversation with the Claude Code extension for VS Code

The Claude Code extension puts a chat panel beside your files in VS Code. Two things must be in place before you use it: VS Code 1.94.0 or later, and an account. The account is either a Claude plan that includes Claude Code or, if you pay for API usage, a Claude Console account.

The chat panel needs no separate Claude Code install, because the extension ships with its own copy. Once the extension is installed, signing in is the one step left.

With a project open in VS Code:

1. **Open the chat panel.** Open any file and look at the top right of the editor for the Claude icon, an orange starburst. Click it.
2. **Sign in.** If a sign-in screen appears, choose **Claude.ai subscription** for a Claude plan or **Anthropic Console** for API billing, and finish in your browser.
3. **Ask a question.** The prompt box is the text field at the bottom of the chat panel. Type there and press `Enter`. By default, Claude knows which file is open and sees any text you have selected. It can also search and read other files in the project when the answer depends on them.
4. **Ask for an edit.** A small request works well, such as fixing the typos in the open file.

Know what step 4 will do before you send it. On v2.1.283 or later, a conversation begins in auto mode by default, which means Claude applies the edit without asking you. Switch to Manual mode if you want to approve each edit before it happens.